**Why is MCP's new elicitation style clunkier than `await`?**

*Honestly, I liked pausing my tool to ask the user something. Now I'm decoding state and returning incomplete responses. What do I get for it?*

SEP-2322, the Model Context Protocol's Multi Round-Trip Requests proposal (created 2026-02-03), admits that this programming model is less appealing than awaiting an elicitation, meaning a server's request to the client for more information. It names two benefits in return. An MCP server can go from a single-process stdio server to a multi-process remote server without major rewrites, because the code never assumes that one process handles both the original tool call and the retry. Developers also get a single recommended way to do elicitation going forward.